Electronic shelf labels in a grocery store have room for about one line, so the developer capped Claude's output very tightly. With Claude Haiku 5.5, some labels come back with no words at all, and the logged response shows `stop_reason: "max_tokens"`.

Thinking can explain this. Claude Haiku 5.5 runs with adaptive thinking even when a Messages API request omits `thinking`, and the tokens it spends reasoning count toward `max_tokens`. A small limit can be used up before any text is written.

Two fixes leave room for the label. One is to raise `max_tokens` so it covers thinking as well as the answer. The other is to choose a lower level in `output_config.effort`, the setting that controls how much Claude Haiku 5.5 thinks; at a lower level the model thinks less and can skip thinking on simpler requests.